"The brief's own words always win" when a client's design brief fixes a visual direction, including when it requests a look typical of AI-generated design, such as a warm cream background with a terracotta accent or a broadsheet-style layout. The restriction applies only to what the brief leaves open: a free axis should not be filled with one of those defaults. This rule comes from the frontend-design skill in anthropics/claude-plugins-official, which treats its five listed AI-design traits as legitimate for some briefs yet as defaults rather than choices.